Running a replay of recorded sessions from a climbing-gym route planner, a developer sees an unexpected warning about a credential. A teammate's logger had saved every header along with each request.

The tool is `drop_block_probe.py`, the probe for preserved thinking on models such as Claude Mythos 5.1. Preserved thinking is the Claude API check that a replayed `thinking` block still matches the conversation that produced it. From a capture, the probe reads the request body and the `anthropic-beta` header and nothing else, and it warns when a capture carries a credential.

The saved headers were never needed. The probe authenticates against `/v1/messages` with `ANTHROPIC_API_KEY`, or with `ANTHROPIC_AUTH_TOKEN`, which is the only one sent when both are set. The logger should be narrowed to the body plus `anthropic-beta`, leaving out `x-api-key` and `Authorization`.